**Keeping scheduled tasks on and old keys out**

Cloud scheduled tasks get turned off, active sessions can lose the use of stored API keys, and those keys can remain in storage: all three can follow from one action on a Claude Code cloud environment. To avoid them, move the scheduled tasks to a different environment, wait for sessions relying on the environment's network secrets to complete, and remove the secrets you no longer want. Do this before you archive the environment.